Core libraries and SDK wrappers share one color when a codebase is diagrammed with the light-theme palette from the Playground plugin's code-map template: #f3e8ff, or purple-100. The template (`code-map.md`, in Anthropic's anthropics/claude-plugins-official repository) guides interactive architecture diagrams in which components are nodes grouped by layer. Purple-100 is the node fill of the layer that the palette names SDK/Core.